Hours into a session in Claude Cowork, a museum's newsletter editor finds the drafts clipped, hard to follow and nothing like his own prose. Anthropic noted in July 2026 that Claude Fable 5 has certain writing defaults users may notice, such as a more terse or hard-to-follow style in longer sessions. He can change voice, tone and style by prompting or by adding a line to his project instructions, for example "use plain, straightforward, direct language."

For documents that need his specific voice, he can use connectors or existing files to have Claude read through his past writing. Claude then saves what it finds as a skill, a saved procedure it can call on the next time he does similar work. If he uses memory, he should occasionally check what Claude has saved about his writing preferences.